**`/status` lists my CA file under "Additional CA cert(s)", so Claude Code loaded it. Why am I still getting certificate errors?**

That row doesn't prove the file loaded. In Claude Code's `/status` output, **Additional CA cert(s)** simply displays the path held in `NODE_EXTRA_CA_CERTS`, the variable for trusting a custom Certificate Authority, and performs no check on the load. It differs from the mTLS client cert and key rows, which appear only after a successful load.

Confirm it in the debug log instead:

```bash
claude --debug
```

In `~/.claude/debug/<session-id>.txt`, a successful load produces a line beginning `CA certs: Appended extra certificates from NODE_EXTRA_CA_CERTS`. If Claude Code couldn't read the file, you'll find a `Failed to read` or `Failed to load` line giving the reason.